**Policy lost after adding a metrics variable to a machine**

An administrator of a Claude apps gateway deployment puts `OTEL_EXPORTER_OTLP_METRICS_TEMPORALITY_PREFERENCE` in a machine's managed settings to get cumulative metrics. With only that change, the egress allowlist stops applying to Code tab sessions under a `cli` policy, and both those sessions and Cowork sessions drop further policy that Claude Desktop hands down as parent settings. One more setting prevents the loss. Find the highest-priority settings source on the same machine and add `parentSettingsBehavior: "merge"` to it.